Two assistants built on the Claude API can handle similar questions and still be billed differently. One looks up order status through a function that the application itself executes, and it pays only what an ordinary request would pay for tokens. The other answers news questions by searching the web on Anthropic's infrastructure, and every search performed adds a charge on top of tokens. The first uses a client-side tool, and the second uses web search, one of the server-side tools whose usage can add to the bill.